**Q: Docker containers run as root, right? So why would my Claude Platform MCP tunnel need a chown step?**

These don't run as root. In the Docker Compose deployment of MCP tunnels (research preview on Claude Platform), the tunnel stack containers run as the non-root UID `65532`, and they need write access to the `data/` directory. Handing ownership to that UID is how they get it:

```bash
mkdir -p mcp-tunnel/{config,data}
cd mcp-tunnel
sudo chown 65532:65532 data
```

The first line creates `config/` and `data/` inside `mcp-tunnel/`, the second moves you into the deployment directory, and the third changes the owner and group of `data/` only. Do this before you write `docker-compose.yaml` and run the setup component, which writes its output to that directory.